**Can I set `additionalProperties: true` so Claude can add useful extras?**

*I extract product specs with structured outputs on the Claude API (`claude-opus-5-6`). I'd like to define `name` and `weight`, then let the model attach anything else it spots.*

Open-ended objects aren't available in structured outputs, the feature that constrains Claude's output to a JSON Schema. Every object must set `additionalProperties` to `false`, and any other value returns a 400 error. As a result, `claude-opus-5-6` can return only the keys you name. Declare each one under `properties`, or as a field of the class or schema you hand to the SDK. If you want `color`, list it:

```json
{
  "type": "object",
  "properties": {
    "name": { "type": "string" },
    "weight": { "type": "string" },
    "color": { "type": "string" }
  },
  "required": ["name", "weight", "color"],
  "additionalProperties": false
}
```

Some rules and limits differ on Claude 5.5 and earlier models.